**How often does Claude Code refresh the headers from `customHeadersHelper`, and can I shorten that?**

By default Claude Code refreshes them after five minutes. The interval comes from the environment variable `CLAUDE_CODE_CUSTOM_HEADERS_HELPER_TTL_MS`, which is measured in milliseconds and defaults to `300000`. To refresh after one minute, you could add it under the `env` key of `~/.claude/settings.json`:

```json
{
  "env": {
    "CLAUDE_CODE_CUSTOM_HEADERS_HELPER_TTL_MS": "60000"
  }
}
```

The variable requires Claude Code v2.1.341 or later, so check your version before relying on it. Exporting it in your shell before launching `claude` also works, for that terminal session.